The dedicated scope of the Keycloak client for a self-hosted Claude Managed Agents deployment needs **Full scope allowed** turned off. This is done from the client's **Client scopes** tab, where the administrator also removes every client scope except `basic`. Two of the removals, `roles` and `web-origins`, are on the second page of the list. Later, the client scopes created for the MCP server's scopes are added to this client as optional.